**Stopping automatic updates on the proxy's Claude Code**

The Claude Code copy behind the self-hosted Agent Proxy, in public beta, should not update itself automatically. Setup handles this on the `agent-proxy` account with two settings that point in opposite directions: `CLAUDE_CODE_DISABLE_NONESSENTIAL_TRAFFIC` is left unset, while an `env` entry in the account's `~/.claude/settings.json` switches the updater off. That entry is `DISABLE_AUTOUPDATER`:

```json
{
  "env": {
    "DISABLE_AUTOUPDATER": "1"
  }
}
```